Returning to a long Claude Code session after a break can cost more than continuing it without pause, because earlier context that was re-read at a discount is now charged at full price. The window is five minutes if you use an API key, a cloud provider, or usage credits, and roughly an hour if you are on a subscription. For subagents, five minutes applies unless you change the setting. What expires at the end of that window is the prompt cache.